A build engineer for an indie synthesizer plugin writes YAML all day. To sort a bug report from the terminal, she has been writing YAML, converting it to JSON in a temporary file and posting that.

The `ant` CLI skips the conversion. `ant messages create` reads the Messages API request body as YAML from a heredoc, a block of text fed to the command between two markers. That includes the schema for Claude structured outputs, which make the response follow a JSON schema. Fields go under `output_config.format.schema.properties`:

```bash
ant messages create <<'YAML'
model: claude-opus-5-6
max_tokens: 1024
messages:
  - role: user
    content: "Extract: the arpeggiator crashes my session on load."
output_config:
  format:
    type: json_schema
    schema:
      type: object
      properties:
        module: {type: string}
        crash: {type: boolean}
      required: [module, crash]
      additionalProperties: false
YAML
```

The JSON comes back in the response's text content block.